Scopes on an Enterprise Admin API key are selected when the key is created in claude.ai, and none can be added afterward. A scope determines what the key may reach in a Claude Enterprise organization. When a program comes to need one more, replace the key. Create a new key that holds every scope the program needs, switch the program to it and check that its calls succeed, and then delete the old key on the API settings page in claude.ai.